A first-year analyst lines up five competitors and their revenues in a single text box, putting a vertical bar between each figure. On screen the columns drift, and the vice president asks why the slide looks sloppy.

The pitch-deck skill in the Pitch Agent plugin of Anthropic's financial-services GitHub repository names this mistake as one of its critical anti-patterns, under the heading Text-Based "Tables". The failure is creating table-like content with separator characters (`|`, tabs or spaces) instead of an actual PowerPoint table object. The skill states flatly that such text is not a table and gives three reasons: the columns will never align properly, the content cannot be formatted consistently, and it looks unprofessional. The fix for the analyst's slide is to rebuild the competitor data as a real table object with rows and columns.